**The unit of `max_list_cost.amount` is cents**

In a Claude Managed Agents (beta) session budget, `max_list_cost` holds the spend cap, and its `amount` counts US cents rather than dollars. This value caps a session at $5:

```json
"max_list_cost": {"amount": "500", "currency": "USD"}
```

By the same reading, `"125"` means $1.25 and `"50"` means 50 cents. Someone who writes `"50"` while thinking of fifty dollars has set a cap of half a dollar.